**Tracing a tool call through its API traffic**

Logs from a weather bot can be hard to interpret for anyone who hasn't studied what passes between the application and Claude during tool use. A good starting point is the case of one tool call, which rests on two requests and two responses. Anthropic goes through that traffic one field at a time in a Claude Platform thinking example, "Reading the requests of a Messages API tool loop."